An analyst covering health technology vendors is drafting a note on Carta Healthcare, the company whose Lighthouse platform uses Claude for clinical registry abstraction. His question is simple: did Carta Healthcare treat its AI supplier as a one-time choice, or did it signal more work together?

Andrew Crowder, Vice President of Engineering at Carta Healthcare, answered this in the company's Claude case study. He said Carta Healthcare was excited to grow its usage of Anthropic's models. He added: "We also look forward to expanding our technical relationship as we explore new possibilities with Claude." The analyst can report two stated intentions, more usage of Anthropic's models and a broader technical relationship, and attribute both to Crowder. They are expressions of intent from Carta Healthcare's engineering leader, and his note should frame them that way.